A debugging panel for a car parts compatibility bot has two empty boxes, "asked the internet for" and "got back". The developer's stream parser finds neither value where it looks.

With Claude's web search tool and Messages API streaming, the two arrive differently. The query comes in a `content_block_delta` event whose `index` matches the `server_tool_use` block:

```sse
event: content_block_delta
data: {"type": "content_block_delta", "index": 1, "delta": {"type": "input_json_delta", "partial_json": "{\"query\":\"latest quantum computing breakthroughs 2025\"}"}}
```

The results come inside the `content_block_start` event of the `web_search_tool_result` block:

```sse
event: content_block_start
data: {"type": "content_block_start", "index": 2, "content_block": {"type": "web_search_tool_result", "tool_use_id": "srvtoolu_xyz789", "content": [{"type": "web_search_result", "title": "Quantum Computing Breakthroughs in 2025", "url": "https://example.com"}]}}
```

The first box reads `partial_json`, and the second reads `content_block.content`. To pair them, the panel matches `tool_use_id` against the `id` of the `server_tool_use` block, here `srvtoolu_xyz789`.